The tabular-review skill, in the corporate-legal plugin of Anthropic's claude-for-legal repository, has Claude settle the output format with the user before a review begins. Claude is told to ask whether the team works in Excel (`.xlsx`) or Google Sheets. Whichever is chosen, CSV and markdown versions are always written as fallbacks. The output goes to the deal folder, to Drive, or wherever the user says.